Questions about conversion lag and cohort maturity have a dedicated skill in one Claude marketplace plugin. Its method has two parts: settle on one date basis, acquisition or conversion, and apply it consistently; and base any estimate of maturation solely on comparable historical cohorts that are available. This read-only skill is attribution-conversion-lag, included in Attribution PPC & Organic - Automations.app.